**Does the 300k output beta work with Claude Opus 5.6?**

*My Java batch jobs use `claude-opus-5-6`. I assumed adding `.addBeta("output-300k-2026-03-24")` lets any model take a bigger `max_tokens`.*

No, the beta is limited by model. `output-300k-2026-03-24` lifts the `max_tokens` cap to 300,000 for Message Batches only on supported models, and it is not supported on Claude Opus 5.6 or Claude Sonnet 5.6. Moving your job from Opus 5.6 to Sonnet 5.6 therefore wouldn't unlock the higher cap either.

To use the 300,000 limit, your batch requests need a model that supports the beta. In the Claude Java SDK, such a batch goes through `client.beta().messages().batches()`, with the `.addBeta(...)` call placed on the outer `BatchCreateParams` builder.